Departure notices at a ferry terminal come from a Java service in which Claude checks sea conditions and passenger counts through tools. Only the concluding text belongs on the screen. A colleague who works in Python says to call `until_done()`, yet the Java developer can't find it.

The Java SDK's `BetaToolRunner`, part of the beta tool runner that executes Claude's tool calls and sends back the results, has no `until_done()` shortcut. The Java approach is to iterate until the runner is exhausted and keep the most recent message. With `runner` built by `client.beta().messages().toolRunner(...)`:

```java
BetaMessage finalMessage = null;
for (BetaMessage message : runner) {
    finalMessage = message;
}
for (BetaContentBlock block : finalMessage.content()) {
    block.text().ifPresent(textBlock -> IO.println(textBlock.text()));
}
```

Each pass overwrites `finalMessage`, so it holds Claude's last message when the first loop ends. The second loop prints that message's text blocks.